**Our Claude Console sidebar says "Account managed by AWS". Do we follow the normal AWS KMS steps for bringing our own encryption key?**

No. That label means your organization uses the separate setup for customer-managed encryption keys (CMEK) on Claude Platform on AWS, so follow that procedure.

Organizations without the label use the standard CMEK setup with AWS KMS, which has three parts. First, you create a key in AWS KMS. Second, you give Anthropic access to that key through its key policy. Third, you put the key to use in Claude Platform or Claude Enterprise. Check the sidebar before anyone creates a key, because the label decides which of the two procedures applies to you.